Three minutes instead of hours is the reduction that Anthropic claims for repetitive tasks once an organization encodes its expertise and its unique workflows in reusable form for Claude. The "3-minute workflows" figure comes from Anthropic's on-demand webinar with Marius Buleandra, and the reusable form it refers to is Agent Skills.